`openWorldHint` is a boolean field of `ToolAnnotations`, the optional hints passed to the TypeScript Agent SDK's `tool()` through `extras.annotations`. It defaults to `true`, which means the tool interacts with external entities, as a web search tool does. Setting it to `false` says that the tool's domain is closed, as with a memory tool. Like the other annotations, it is a hint that clients should not rely on for security decisions.